After fixing history edits in a warehouse inventory agent on Claude Fable 5.1, a developer wants the handover to survive her move to another team. Her successor needs to know what guards against a relapse.

Preserved thinking on the Claude API invalidates `thinking` blocks when earlier turns change. The migration report ends by recording what was set where for three items:

- the production setting, `"error"` or `"drop_block"`, set explicitly
- the CI replay, where one multi-turn capture per traffic class runs with `"error"` so that a new edit fails the build
- the alert, which fires on the first `prefix_binding_mismatch` entry per conversation

The last heading covers next steps and approvals: a measurement budget, an eval prerequisite, or "no changes recommended". That final outcome counts as success when the test slice replayed thinking on most turns and nothing was dropped.